Beta status applies to parallel tool use, where one Claude response carries multiple tool calls, when it is reached through Managed Agents. The Messages API route has no beta label and is simply available. Neither route restricts the model, since both cover all models. The platforms offering this pair of options are Claude Models on Google Cloud (Anthropic managed), Claude Platform on AWS, and the Claude API.